**Q: I already listed the hosts on the credential in claude.ai, so I planned to omit `allowed_hosts` from the self-hosted Agent Proxy's secrets file, or set it to `*`. Fine?**

Neither works. `allowed_hosts` is required on every entry, and a bare `*` is refused. This list, not the credential's hosts, decides where a secret may go.

Each item takes one of two forms:

* An exact host with at least one dot, such as `api.example.com`
* `*.` followed by a domain of at least two labels that you control

Wildcards over some shared domains are refused too. That covers only some of them, so don't use a wildcard over any domain where anyone can register a name.